Behind the `identity-assertion-jwt` feature flag is an Experimental ability to receive Identity Assertion JWT Authorization Grants (ID-JAGs) as an MCP server's authorization server in the Enterprise-Managed Authorization flow. It dates from version 26.7.0. Because vendors follow different revisions of the IETF draft for ID-JAG, the revision matters: the vendor's guide for this feature is written against revision 01. The flag belongs to Keycloak.